A bakery owner remembers a scheduled post that once went out with an empty box where the cake photo should have been, and he does not want a repeat. The social-content-engine skill in Anthropic's Small Business plugin has a check for this that Claude is told to make before staging any post, that is, before scheduling it for later. Every asset URL, the link to the image attached to a post, must be a permanent export URL. It must not be an autofill response thumbnail, the preview image that comes back in an autofill response. Those thumbnails expire in minutes and attach as broken images. For HubSpot staging the attachment has to be a public URL, and a Canva export URL works, so the exported PNG link is what belongs on the bakery's post.